Blurry check photos get rejected by a bookkeeping app's deposit tool. To help Claude explain the problem to the customer, the developer returns the rejected photo along with the failure notice. Successful deposits go through, but these failure reports never reach Claude.

A failed tool result in the Claude Messages API may carry only text. When a `tool_result` has `status: "failed"` (used with async tools) or `is_error: true`, any block of another type in `content`, such as an image, produces the 400 error ``all content must be type `text` if `is_error` is true``. The API returns it before calling Claude.

The developer should drop the image and describe the trouble in words, making sure the text isn't empty:

```json
{
  "type": "tool_result",
  "tool_use_id": "toolu_deposit_1",
  "status": "failed",
  "content": [{"type": "text", "text": "Photo too blurry to read the amount."}]
}
```